**I assumed the Bedrock session at Code with Claude was meant to end with something that runs, not just notes to take home. Is that right?**

Yes, going by how it was described. The 45-minute Code with Claude session in San Francisco, "From Code to Orchestration: Building with Claude in Amazon Bedrock," stated its outcome directly: "You'll leave with a working, team-tuned agentic dev environment on Bedrock." Its description listed what attendees would do to get there, which was to set up Claude Code in Amazon Bedrock, give it their team's conventions through CLAUDE.md, and convert everyday workflows into reusable agent skills. That working environment on Amazon Bedrock was the session's stated aim for its attendees.